**The `fallback_credit_token:` error prefix**

`fallback_credit_token:` begins the message of every token error in Claude's fallback credit beta (`fallback-credit-2026-07-01`), where a retry redeems a token from a refused request. These errors are 400 `invalid_request_error` responses unless a particular error is documented with another status. One example:

```text
fallback_credit_token: has expired; retry without it
```

A 400 whose message lacks the prefix is not a token error; it comes from the fallback model's own validation.